**Will my bulk offboarding job handle a departing owner too?**

*It loops over a leavers list and calls the endpoint below for each Claude Enterprise member. This month the list includes one owner and one membership admin.*

```
DELETE /v1/organizations/users/{user_id}
```

Those two need separate handling. A member who holds an administrative role, such as owner or membership admin, can't be removed through the Admin API. Downgrading them by API first is no workaround, since such members can't be modified through it either. Administrative roles are assigned in claude.ai organization settings rather than by API.

Have the job check each person's role before the delete; the email lookup (`client.organization.users.list(email=...)` in the Python SDK) returns `role` along with `id`. Flag the administrators for a person to deal with.